**Q: If I cache my entire prompt, does time to first token on the Claude API drop to roughly zero?**

No. Time to first token (TTFT) is how long a response takes to start after the request is sent, and it has two parts. One is the time to read whatever portion of the prompt isn't cached. The other is a floor that depends on the model, and that floor remains however much of the prompt is cached.

Note also what stops the clock. The first token counts even when it is a thinking token, so TTFT marks the start of the response, which is not necessarily the first text a person can read. Caching's gain in seconds can be too small to see, so time the cached and uncached versions on your own workload.